# User-level and computer-level profiles on a Mac running Claude Desktop for Claude for Government

A Mac can carry Claude Desktop settings in two configuration profiles, one at the user level and one at the computer level, which the app's messages call the machine profile. For a Claude for Government deployment, settings that are split between the two cause visible problems, and the computer-level profile is where they belong.

The first problem is a message at launch that begins "Ask your IT administrator to put every Claude setting in this Mac's machine profile". Claude Desktop versions earlier than 19.9903.0 show a box that begins "Claude's settings on this Mac need attention from your IT administrator" instead. Both mean that the user-level profile sets keys that the computer-level profile doesn't. An administrator either copies those keys into the computer-level profile or removes the user-level profile.

The second problem concerns `bootstrapUrl`, the key holding the address at which the app reaches Claude for Government. When it is missing from the computer-level profile, the Mac can show only the claude.ai sign-in screen, with no organization option. On a Mac with both profiles, the remedy is to copy every key into the computer-level one.

Profile placement is not the only cause of that screen. It appears whenever the configuration did not reach the app: an undelivered profile, a misspelled key name, a value in the wrong location (or, on Windows, the wrong registry type), or an app that was never relaunched. The management console confirms delivery, and a diagnostic report shows what the app read. Each of these fixes ends with fully quitting Claude Desktop and reopening it.